**Targeted questions instead of "is this correct?"**

"Extract the general lemma, find a 2×2 counterexample" and "does this accidentally prove RH?", where RH stands for the Riemann Hypothesis, are the kind of prompts a verifier can use to attack a proof in a specific way. They replace the general question "is this correct?" in the math-olympiad plugin for Claude Code, found in Anthropic's `claude-plugins-official` marketplace. Its README labels this method pattern-armed adversarial checks.